Four kinds of setting can't accompany the `compaction` param in an API request: the output format (`output_format` or `output_config["format"]`, counting the one inside each of the `fallbacks`), `stop_sequences`, `context_management`, and a `tool_choice` of `any` or `tool` that forces a tool. You don't need to strip them by hand when using the Anthropic Python SDK tool runner with the `compact-2026-09-04` beta. The runner drops them from the summary request and restores them on later requests when you compact with `runner.compact_before_next_turn()`.